# Migration plan: moving a Claude workload with thinking to another platform

A team runs long conversations on the Claude API and wants to continue them on Microsoft Foundry, some on a newer model. The stored history contains thinking blocks, the response blocks that record Claude's reasoning.

**Platform status.** Thinking blocks are stable on the Claude API, Microsoft Foundry, Amazon Bedrock (bedrock-runtime included), Claude Platform on AWS, and Claude Models on Google Cloud, whether Anthropic managed or Google managed. The feature is eligible for zero data retention (ZDR), though restrictions apply to Covered Models.

**Model support.** Confirm that the target model is one of these:

- Fable: `claude-fable-5-2`, `claude-fable-5-1`, `claude-fable-5`
- Mythos: `claude-mythos-5-2`, `claude-mythos-5-1`, `claude-mythos-5`, `claude-mythos-preview`
- Opus: `claude-opus-5-6`, `claude-opus-5-5`, `claude-opus-5`, `claude-opus-4-8`, `claude-opus-4-7`, `claude-opus-4-6`, `claude-opus-4-5-20251101`
- Sonnet: `claude-sonnet-5-6`, `claude-sonnet-5-5`, `claude-sonnet-5`, `claude-sonnet-4-6`
- Haiku: `claude-haiku-5-5`, `claude-haiku-4-5-20251001`

**What to copy.** Export each `signature` exactly as stored. That field is the complete thinking in encrypted form, and the API relies on it to confirm that Claude authored the block and to recover the reasoning later. It has the same value under every `display` setting. Because it is opaque, the export must neither parse it nor assume a length.

**Portability limits.** Signatures work across platforms, but some models produce blocks that are usable only in the originating account or one linked to it. Models with preserved thinking also tie each block to the system prompt, tools and messages that came before it, so check any prompt edits planned for the move.

**Model changes.** Send the old model's blocks along. The API discards whatever the new model can't read and charges nothing for it, while stripping those blocks in your own code gives up a fallback credit. On later user turns, resending is recommended: the API keeps or strips blocks depending on the model and bills only the kept ones.